`drawImage` is the Zoom Apps SDK Layers API method that adds images such as backgrounds, overlays and borders, taking a JavaScript `ImageData` object. The Zoom plugin's performance tips for immersive mode advise minimizing calls to it by batching updates, and pre-rendering complex backgrounds to a canvas. A background drawn on a canvas is then sent in one call:

```javascript
const imageData = ctx.getImageData(0, 0, 1280, 720);
await zoomSdk.drawImage({
  imageData,
  x: 0, y: 0, zIndex: 0
});
```